**I'm writing a data class for vault credentials in the Claude Managed Agents beta. Apart from the ID and the auth details, which fields should it have?**

A `BetaManagedAgentsCredential`, the object returned by `POST /v1/vaults/{vault_id}/credentials`, has six fields beyond `type`, `id` and `auth`:

- `vault_id`: the identifier of the vault that the credential belongs to.
- `created_at` and `updated_at`: timestamps in RFC 3339 format.
- `metadata`: a map of arbitrary keys to string values.
- `display_name`: a human-readable name, which is optional and can be null.
- `archived_at`: the time at which the credential was archived, or null if it isn't archived.

Your class therefore has to accept null for both `archived_at` and `display_name`, and it has to cope with `display_name` being missing altogether.